# Worked Example: From Repository Signals to MCP Servers

The claude-code-setup plugin's claude-automation-recommender skill (anthropics/claude-plugins-official) includes a quick-reference table of detection patterns. Each pattern pairs something visible in a codebase with an MCP (Model Context Protocol) server, a connector between Claude and an external tool or service. This example applies the table to a hypothetical Next.js project with the following signals:

```
dependencies:  @anthropic-ai/sdk, @supabase/supabase-js
files:         docker-compose.yml
also found:    a Slack webhook URL
```

**Framework.** React, Vue or Next.js points to Playwright MCP, so this project matches.

**Libraries.** Popular npm packages suggest context7. The `@anthropic-ai/sdk` package has a row of its own, which suggests context7 for Anthropic docs.

**Database.** The `@supabase/supabase-js` dependency maps to Supabase MCP. Had the project used `pg` or `postgres`, the match would have been PostgreSQL MCP. Convex MCP would have matched on any one of three signals: `convex` in the dependencies, a `convex/` directory, or `convex.json`.

**Containers.** The `docker-compose.yml` file is the signal for Docker MCP, which the skill's reference calls best for container management. It recommends that server for orchestration when a Compose file exists, for building images when a Dockerfile is present, and for container debugging through logs and exec.

**Messaging.** Slack webhook URLs indicate Slack MCP, rated best for Slack workspace integration. The reference suggests it for sending notifications when a team uses Slack, for deployment notifications to alert channels, and for posting updates during incident response.

Five servers match in total. According to the plugin's README, the skill recommends only the top 1-2 automations in each category, and it is read-only, so it modifies no files.